Setting effort to `low` on Claude Fable 5 is a tradeoff with a measured price. Effort is the Claude Platform lever that exchanges cost for intelligence, and Anthropic tested this level on WideSearch, DeepWideSearch, BrowseComp and GDPval. Cost per task dropped by a third to a half, while scores slipped by 1 to 3 points. These numbers describe one model on four benchmarks and serve as a guide until checked on real tasks.